An agent that should work with code hosted on GitHub gets the repository through its session: Claude Managed Agents mounts a repository as a session resource. The Go code gives the repository address, the path to mount it at and a GitHub token, then hands the result to `client.Beta.Sessions.New`.

```go
Resources: []anthropic.BetaSessionNewParamsResourceUnion{
    {
        OfGitHubRepository: &anthropic.BetaManagedAgentsGitHubRepositoryResourceParams{
            URL:                "https://github.com/org/api",
            MountPath:          anthropic.String("/workspace/api"),
            AuthorizationToken: "ghp_your_github_token",
        },
    },
},
```

This block is the `Resources` field of `anthropic.BetaSessionNewParams`, and the union variant for repositories is `OfGitHubRepository`.